Two days of comparing saved request bodies have turned up nothing for the author of a chess-analysis companion. The earlier turns reappear unchanged in each new Claude API request, thinking is enabled, and still the whole conversation is billed as newly stored on every turn.

The symptom is `usage.cache_creation_input_tokens`, the tokens written by prompt caching, sitting near the full conversation size. One cause cannot be seen in the payload. With thinking enabled on a Claude model that strips prior-turn thinking blocks, the cache invalidation happens server-side. Payload diffing cannot localize it, and neither can cache diagnostics, the opt-in server-side request comparison offered where the platform has it.

This case is ruled in or out from the model. The author should establish whether thinking is on and whether the chosen model strips earlier thinking blocks before running any more diffs.